**How do requests to Claude Models on Google Cloud (Anthropic managed) authenticate?**

*I'm calling it over raw HTTP. What goes in the auth header?*

Send a Google OAuth 2.0 access token in an `Authorization: Bearer` header. Claude Models on Google Cloud (Anthropic managed) is the Claude API run by Anthropic and reached through your Google Cloud project, and every request to it carries that token. The token has the `https://www.googleapis.com/auth/cloud-platform` scope.

```text
Authorization: Bearer <Google access token>
```

Leave out the `x-api-key` header that a Claude API request would carry. On a machine with the gcloud CLI, `gcloud auth application-default print-access-token` prints a token from Application Default Credentials. These tokens are short-lived, so generate a new one when you need it instead of storing it.